Omar types "Design Team" into the sharing window of his Claude project and nothing comes up, although he knows his company has a group with that name.

Sharing a Claude project with a group is in beta and requires an Enterprise plan. Before it works, an admin must turn on "Share projects with this group" in the group's visibility settings. A newly visible group can take a few minutes to appear in the picker. After that, Omar does the following:

1. Click "Share" to the right of the project name.
2. Type the group name in the "Add people or groups" field.
3. Select the group, which appears with a group icon and the label Group.
4. Select "Can view" or "Can edit."
5. Click "Share."

If a designer can't open the project immediately, Omar should wait, since access changes can take up to five minutes to apply.